A logistics firm's dispatch tools are written in C#, Go, Java and Rust. When Claude declines a fast request, the backup model should answer at the ordinary pace, and the developers are unsure how to send an explicit empty value from these languages.

What they need is a `null` speed on the fallback entry, the item naming the model that takes over a refused request. Omitting the field is a different instruction, so the SDK's own form matters.

C#:

```csharp
new BetaFallbackParam(model) { Speed = null }
```

Go:

```go
ExtraFields: map[string]any{"speed": nil}
```

Java:

```java
.speed(Optional.empty())
```

Rust:

```rust
Nullable::Null
```

For client-side fallback, run by SDK middleware, `null` belongs on every entry of a fast mode request. For server-side fallback, run by the Claude API, it yields standard speed with the `server-side-fallback-2026-07-01` beta, while `server-side-fallback-2026-06-01` treats it as not set.